The lead of a small e-commerce team is writing an onboarding note for a returns-handling agent built on Claude Managed Agents (beta). Some colleagues use Macs with Homebrew, others run Linux, and she needs a one-line way for each to get Anthropic's command-line tool.

That tool is the `ant` CLI. The install script, fetched with curl, works on macOS, Linux and Windows Subsystem for Linux (WSL):

```bash
curl -fsSL https://platform.claude.com/install/ant.sh | sh
```

On macOS, Homebrew is a second option:

```bash
brew install anthropics/tap/ant
```

Her note can give the curl line to the Linux users and let the Mac users choose either command. Once it is installed, each person can sign in with `ant auth login`, the recommended way to authenticate for local development.